**Q: Changed a setting in Claude Code and got `Make this change again later: <path> could not be updated, so it applies to this session only`. Did it work or not?**

It worked temporarily. The change is active in the session that you have open now, but Claude Code was unable to update the file shown at `<path>`, so the change wasn't stored there. It won't carry beyond the current session. As the opening words of the message say, you need to make the same change again at a later time if you want to keep it.